Copywriters at an advertising firm paste the standing directions they give Claude into a shared document, so that a style-guide app can collect good examples. The document is always out of date.

If the firm is a Claude Enterprise organization, the Compliance API can supply the text directly. Its user preferences endpoint returns the instructions that an organization's current members saved for Claude. The endpoint is in beta and is available only for Claude Enterprise organizations.

```bash
curl --fail-with-body -sS \
  "https://api.anthropic.com/v1/compliance/organizations/91012d09-e48b-438e-a489-1bebfd8fa6f9/user_preferences" \
  -H "x-api-key: $ANTHROPIC_COMPLIANCE_ACCESS_KEY" \
  -H "anthropic-version: 2026-10-21"
```

The path takes the organization's UUID. Although the URL sits under `organizations`, the required scope is `read:compliance_user_data`, not `read:compliance_org_data`. A Compliance Access Key without it gets 403 Forbidden. Some members' instructions are withheld, so the app's collection may be incomplete.